The team behind a pharmacy chain's refill-message drafter assumes its signed Business Associate Agreement (BAA) with Anthropic extends to any new Claude feature. The drafter handles protected health information (PHI), and the team wants to move it into a workspace with extra safeguards.

That move isn't allowed with Enterprise Frontier Safeguards (EFS), which is in beta. EFS is not a HIPAA-eligible service, and a BAA doesn't cover it. PHI must not be sent to a workspace that uses EFS.

The limit also shows up when getting access. On Claude Platform, accepting the EFS terms gives access only to organizations that don't process PHI, and having a BAA with Anthropic doesn't change that. The refill drafter therefore has to run in an organization that doesn't get EFS, while EFS goes to an organization that has no PHI.